**Before I click Add Server on a card import, can I see what I'm really getting? I also already have a server called `weather`.**

Yes on the preview, and the name clash is handled for you. In the MCP Inspector web client (2.21.0 or later), the step that configures a Server Card's remote includes **What will be saved**, which shows the URL and headers exactly as they will be saved and sent, with secret values masked.

**Validation** reports the schema check, the URL that answered, and warnings such as a card fetched over plain HTTP, with a count of each kind in its header. **Server name** defaults to an id derived from the card's name. When a server already has that id, the next free one is used, such as `weather-2`.